Two mobile developers at a church are adding a live Zoom webinar to the congregation's app, one on iPhone and one on Android, and they ask whether their join code will look alike.

It differs. In the Zoom plugin's Meeting SDK webinars reference, from Anthropic's knowledge-work-plugins repository, iOS has a dedicated webinar parameter object and method, with `webinarToken` set only if the user registered. Android reuses the meeting join API and puts the webinar ID in `meetingNo`.

```swift
let joinParam = ZoomSDKJoinWebinarParam()
joinParam.webinarNumber = webinarNumber
joinParam.userName = "Attendee"
joinParam.userEmail = "attendee@example.com"
joinParam.webinarPassword = password
joinParam.webinarToken = registrantToken  // If registered

meetingService.joinWebinar(with: joinParam)
```

```kotlin
val joinParams = JoinMeetingParams().apply {
    meetingNo = webinarId
    displayName = "Attendee"
    password = webinarPassword
}

meetingService.joinMeetingWithParams(context, joinParams, JoinMeetingOptions())
```